# Exercise: repair a plan for adding a `wag` credential

A `wag` credential tells a self-hosted Claude Managed Agents server to obtain an agent's OAuth token through a workload authorization grant (beta). A developer whose server uses single sign-on drafts this plan. Find the four problems.

1. Over HTTP, send `x-api-key` and `anthropic-beta: managed-agents-2026-04-01`.
2. With the `ant` CLI, pass `--beta self-hosted-2026-12-01` and supply `auth` on standard input.

## Solution

**Authentication.** With single sign-on, `Authorization: Bearer <token>` replaces the `x-api-key` header.

**HTTP beta header.** Creating the credential needs `self-hosted-2026-12-01` as well. No other request in giving an agent access needs it. The corrected request goes to the vault's credentials path with `display_name` and `auth` in the JSON body:

```bash
curl -sS --fail-with-body "$ANTHROPIC_BASE_URL/v1/vaults/vlt_011CZkZDLs7fYzm3hXhGLUvx/credentials" \
  -H "Authorization: Bearer <token>" \
  -H "anthropic-version: 2026-10-21" \
  -H "anthropic-beta: managed-agents-2026-04-01,self-hosted-2026-12-01" \
  -H "content-type: application/json" \
  -d '{"display_name": "Tickets", "auth": {"type": "wag", "mcp_server_url": "https://mcp.example.com/tickets", "scope": "tickets:read"}}'
```

**CLI beta flag.** Because `--beta` replaces the default beta, naming one value drops the other. Use `--beta managed-agents-2026-04-01,self-hosted-2026-12-01`.

**CLI input.** Certain `ant` releases silently discard `scope` when `auth` arrives on standard input. Give `ant beta:vaults:credentials create` the flag instead:

```bash
--auth '{type: wag, mcp_server_url: "https://mcp.example.com/tickets", scope: "tickets:read"}'
```

Whichever route is used, the plan also needs a closing check. When the response shows the sent scope or tenant as `null` or omits it, delete the credential and add it again.